The Legal Productivity Plugin, Anthropic's plugin for in-house legal teams, is installed with two commands run in order. The first adds the anthropics/knowledge-work-plugins repository as a plugin marketplace, and the second installs the plugin from that marketplace under the identifier `legal@knowledge-work-plugins`.

```
claude plugin marketplace add anthropics/knowledge-work-plugins
claude plugin install legal@knowledge-work-plugins
```